**A research agent that should stay off certain websites**

A research agent built on Claude Managed Agents may need to skip a handful of low-quality sites, or consult nothing beyond a short approved list. Since the August 19, 2026 release, both limits could be expressed in the agent's toolset, `agent_toolset_20260401`. The place to write them was the `configs` entry for `web_fetch` or `web_search`, using `blocked_domains` to exclude sites or `allowed_domains` to name the permitted ones. Those entries took extra options as well: fetching accepted `max_content_tokens`, while searching accepted `user_location`.